**Still pinned to `claude-sonnet-4-6` and `claude-opus-4-7`. Must we move to the 5-series before using the bash tool?**

No upgrade is needed, since both of those models support the Claude API bash tool. Across the Opus, Sonnet and Haiku families, the supported model IDs are:

- **Haiku:** `claude-haiku-5-5`, `claude-haiku-4-5-20251001`
- **Sonnet:** `claude-sonnet-5-6`, `claude-sonnet-5-5`, `claude-sonnet-5`, `claude-sonnet-4-6`
- **Opus:** `claude-opus-5-6`, `claude-opus-5-5`, `claude-opus-5`, `claude-opus-4-8`, `claude-opus-4-7`, `claude-opus-4-6`, `claude-opus-4-5-20251101`

The bash tool lets Claude request shell commands that your application executes. Add it to a request for any of these models with `{"type": "bash_20250124", "name": "bash"}` in the `tools` list. The tool also supports Fable and Mythos models.